While reviewing a pull request, an open-source maintainer notices that a contributor has committed a file from the `.claude` folder holding his own option values for a Claude Code plugin. She is unsure whether that file belongs in the repository.

The plugin-settings skill in Anthropic's plugin-dev toolkit (GitHub repository anthropics/claude-plugins-official) answers this under the file's lifecycle. Files following the `.claude/plugin-name.local.md` pattern, which store a plugin's per-project settings and state as YAML frontmatter plus a markdown body, are user-managed. They are not kept in git, and they should be listed in `.gitignore`.

The maintainer asks the contributor to remove the file from the commit. If the plugin is named my-plugin, its settings file is `.claude/my-plugin.local.md`, and she adds that path to the project's `.gitignore` so that each user manages their own copy outside version control.